As its only upload check, a tattoo-studio booking app asks the Claude API how many tokens a client's reference picture costs. A number back means a green tick. Now and then a ticked picture is refused when the real request goes out.

The tick promises more than the check can. Claude's Token counting endpoint estimates an image's token cost from its dimensions and does not fully process the image. A successful count therefore says nothing certain about the Messages API's request limits, and an image can count successfully yet be rejected when it is sent.

Treat the count as a cost estimate. The app should still handle a rejection from the Messages call and let the client pick or shrink another picture at that point.